**Q: Structured Outputs v2 is just a version bump, right? If I give Claude Sonnet 5.6 a schema, the API still promises a response that fits it?**

No, that promise is gone. Anthropic describes Structured Outputs v2 as a breaking change: the API no longer guarantees that a response matches your schema. Both Claude Sonnet 5.6 and Claude Opus 5.6 use Structured Outputs v2, so the change reaches either model. Code that assumes every response conforms to the schema needs updating before you switch. According to Anthropic's Dec 21, 2026 changelog entry, a response that can't match ends with a new stop reason, `schema_enforcement_failed`, while Amazon Bedrock returned a 400 error instead at that time.